The Claude Agent SDK is a collection of tools that helps developers build agents on top of Claude Code. At OffDeal, an AI-native investment bank whose agent Archie is built on it, the SDK links prototyping to production. Anthropic's case study of OffDeal says the team can prototype new capabilities in Claude Code and push them to production almost overnight, because both environments run on the same SDK.